**Q: I'm out of ideas on a Zoom chatbot bug. Who do I ask, and what should I send them?**

Three places are named in the Team Chat troubleshooting guide of the partner-built Zoom plugin (anthropics/knowledge-work-plugins): the Zoom Developer Forum at devforum.zoom.us, GitHub Issues on zoom/chatbot-nodejs-quickstart, and Developer Support at devsupport.zoom.us.

A support request should include five things:

1. The Zoom app type (General App OAuth).
2. The full text of the error message.
3. A sanitized code snippet with no credentials in it.
4. Steps to reproduce the problem.
5. Expected versus actual behavior.

Before asking, the guide suggests checking error messages in the console or logs, verifying all credentials, testing with curl or Postman, and reviewing the official samples.